**`no_list_in_force`**

`no_list_in_force` is one of the words that can end Claude Desktop's `main.log` line `[SSH] Whether conversations on <host> may be resumed here:` for a Linux or macOS SSH host; versions before 18.19841.0 word the line differently. It means that no provider list is in force on the host. Either the host's managed settings lack both `"parentSettingsBehavior": "merge"` and an `allowedProviders` list, or a launcher doesn't pass on every option.